**Contract review screen: spinner or substance?**

Reviewers at a property management firm paste lease drafts into an internal tool built on the Claude API. The developer filled the wait with rotating messages such as "Checking clauses…", which are hard-coded and say nothing about the lease on screen. Reviewers have learned to ignore them.

An application that uses thinking, Claude's reasoning about a request, can stream thinking summaries instead. The display has two stages. First, the tool shows a summary of Claude's thinking as it arrives. Then it shows the answer. The text in the waiting area comes from Claude's work on this particular lease, so the canned messages can go. What appears in the first stage is a summary of the thinking.

Anthropic's thinking examples cover this pattern under the title "Streaming thinking summaries."